Pushes succeed for the agent that maintains a parking-garage payment app, so its developer assumes the personal access token he supplied also covers opening pull requests. He has set up nothing else.

In Claude Managed Agents these are two credentials with two jobs. The repository's `authorization_token` gives git access to the mounted repo and does not serve as MCP auth. Pull requests are created with the GitHub MCP server's `create_pull_request` tool, and that server authenticates with an OAuth credential kept in a vault. The vault's ID goes in the session's `vault_ids` list. With the Python SDK (beta):

```python
import os

session = client.beta.sessions.create(
    agent=agent.id,
    environment_id=env_id,
    vault_ids=[vault_id],  # GitHub MCP OAuth credential
    resources=[{
        "type": "github_repository",
        "url": "https://github.com/owner/repo",
        "authorization_token": os.environ["GITHUB_TOKEN"],  # git access only
    }],
)
```

The agent must also declare the GitHub MCP server. For a fine-grained token, `Contents: Read` permits cloning only, and pushing needs `Contents: Read and write`.